Whether a 28 MB request to Claude fits on a partner-operated cloud platform depends on the partner. It stays within the 30 MB ceiling of Claude Models on Google Cloud (Google managed). It goes over the 20 MB ceiling of Amazon Bedrock on AWS. Each of these two platforms sets its request size limit separately from the first-party Claude API, so a developer sizing payloads should confirm the current figure in the Bedrock or Google Cloud platform documentation.